**Q: A procedure just changed. I thought that meant having Claude regenerate the whole flowchart from zero. Is there a quicker way?**

There is, if you have a dedicated Claude Project for process mapping, with your process documents and flowchart standards uploaded to its Project Knowledge. Start a new conversation inside that Project and describe what changed in the procedure. Claude maintains context on the existing diagrams and on your conventions, so it updates the specific sections affected and keeps them consistent with the rest of the chart. You avoid rebuilding the flowchart from scratch each time a step or decision point changes.